**Q: In Claude Code's rewind menu I'd love to hit `o` to choose the highlighted message, but I don't want `o` doing that in every other list. Possible?**

Yes. Bind the `select:accept` action in a `MessageSelector` block. `MessageSelector` is the keybinding context for the rewind menu's message list, so a binding placed there doesn't change any other list. Run `/keybindings` to open `~/.claude/keybindings.json` and add:

```json
{
  "bindings": [
    {
      "context": "MessageSelector",
      "bindings": {
        "o": "select:accept"
      }
    }
  ]
}
```

The action name starts with `select:` because this list is driven by the Select actions and `MessageSelector` has none of its own. Avoid the `Select` context for this, since it covers generic select and list components.